Zero results with a 200 status is a passing test for a caller on Claude Models on Google Cloud (Anthropic managed) or Claude Platform on AWS, because it shows the caller is able to list Safety Cases. Before running that test, change any sample that targets `https://api.anthropic.com` with Claude API credentials so that it uses the cloud platform's base URL and its Google Cloud or AWS credentials. The adjustment is needed in each sample for the beta Safety Cases API.